A developer replacing Claude Opus 4.5 needs a list of changes to make, whether the target is `claude-opus-5-6` or `claude-opus-5-5`. That list is in the Claude Opus 5.6 migration guide. Teams headed for Claude Opus 5.5 can work from it too, keeping in mind that most of its changes carry over rather than all of them. The differences between Claude Opus 5.5 and Claude Opus 5.6 are described in "What's new in Claude Opus 5.6".